**Q: Can someone show me what a failed MCP task looks like on the wire? I expected a top-level JSON-RPC error.**

In the example from SEP-2663, the MCP Tasks Extension proposal created 2026-04-27, the failure sits inside the response's `result` object. The task has `failed` status, a diagnostic `statusMessage`, and a nested `error` holding the JSON-RPC error that the underlying request hit during execution:

```json
{
  "jsonrpc": "2.0",
  "id": 4,
  "result": {
    "resultType": "task",
    "taskId": "786512e2-9e0d-44bd-8f29-789f820fe840",
    "status": "failed",
    "createdAt": "2025-11-25T10:30:00Z",
    "lastUpdatedAt": "2025-11-25T10:40:00Z",
    "ttlMs": 3600000,
    "statusMessage": "Tool execution failed: API rate limit exceeded",
    "error": {
      "code": -32603,
      "message": "API rate limit exceeded"
    }
  }
}
```

SEP-2663 is Final and preserved as a historical record, so the current MCP specification takes precedence.